The thread list of a Claude Managed Agents (beta) session includes advisor threads, each one a consultation with the model that gives the primary thread mid-turn guidance. Such an entry has `parent_thread_id` pointing at the primary thread and `agent` set to `{"type": "advisor", "model": ...}`, where `model` is the advisor model that was configured. Although they are listed beneath the primary thread, advisor threads do not count toward the 25-child-thread limit.